**Java behind a proxy that expects `X-Api-Key`**

If your Java service calls the Claude API through a proxy that takes the key from `X-Api-Key`, the usual `apiKey` builder call no longer fills that header in the Anthropic Java SDK for API version `2026-10-21`; it produces a bearer token in `Authorization`. Leave that call out and write the header directly, using `putHeader` on `AnthropicOkHttpClient.builder()`.

```java
AnthropicClient client = AnthropicOkHttpClient.builder()
    .putHeader("X-Api-Key", apiKey) // no apiKey call
    .build();
```